Two weeks after publishing a status page for a curriculum redesign, an instructional designer sees that it has gone stale. Several units have been finished since. She wonders whether she has to build a new page and send everyone a different link.

She does not. For a page made with the Project Artifact plugin, she updates it by saying:

```
refresh the artifact
```

The plugin redeploys the page to the same URL, so the link her colleagues already have now shows the current status. It also gives her a delta summary, which is a report of what changed since the page was last rendered. She can repeat the same phrase whenever the project moves on.